Grant writers at Lucas's nonprofit use a Python assistant connected to Model Context Protocol (MCP) tools. Long drafts sometimes end mid-sentence, and the staff can't tell whether the text is finished.

A reply that was cut off comes back from the Messages API with `stop_reason` set to `max_tokens`. The Python "Build an MCP client" tutorial (MCP Python SDK 2.4.0 or higher) shows the partial text, adds a note that it is incomplete, and leaves the loop without saving that reply to the conversation history:

```python
final_text.extend(content.text for content in response.content if content.type == "text")

if response.stop_reason == "max_tokens":
    final_text.append("[Reply cut off at the max_tokens limit]")
    break
```

Lucas should also check his limit. The tutorial's model, `claude-haiku-5-5`, thinks adaptively unless told otherwise, and `max_tokens` caps thinking plus the reply, so the tutorial sets it to 10000 to leave room for both.